Spend limits on the Claude API set the maximum cost an organization can incur in a month. Rate limits set the maximum number of API requests it can make over a defined period of time. The limits configured by the service are enforced at the organization level. Beyond those, an organization can define user-configurable limits for its own workspaces.